**Q: I figured connecting Claude to Collibra would be read-only, just for looking things up. Is it?**

It isn't read-only. Collibra's listing in the Claude marketplace says its MCP server, the connection between AI assistants and an enterprise data intelligence platform, can "Create, edit, and enrich assets of any type." The asset tools on the page include:

```
prepare_create_asset
create_asset
edit_asset
get_asset_details
list_asset_types
```

Creation appears in two of the names, `prepare_create_asset` and `create_asset`, and editing in `edit_asset`. The remaining two, `get_asset_details` and `list_asset_types`, refer to an asset's details and to asset types.